Every time Priya rebuilds the Docker-based environment for her team's mobile backend, Claude Code greets her as a stranger and asks her to sign in again. She suspects her account is broken, but this is the default behavior of a dev container, which is an isolated environment defined in `devcontainer.json`. A rebuild discards the container's home directory, and Claude Code keeps its state there.

That state lives in two places. The `~/.claude` directory holds the authentication token, user settings, and session history. A separate file outside that directory, `~/.claude.json`, holds account details, personal MCP servers, and per-project trust. A fix has to preserve both the directory and the file. Priya can do that by mounting a named volume at `~/.claude` and setting `CLAUDE_CONFIG_DIR` to the same path.